Rejected credentials on either side of a self-hosted Claude Managed Agents server, running on the Docker Compose stack for development, lead to the same overall readiness answer, `not_ready`. A broken open database connection leads there too. The individual checks inside the answer tell these cases apart, so look for the one marked `failed`. If the database would not accept the server's login (say, because the password is wrong) or an open connection to it broke, the failed check is `database`. If the Claude API refused the Claude API key, it is `upstream`.